# Questions and Answers on the Automation Recommender's MCP Picks

The claude-code-setup plugin (anthropics/claude-plugins-official) contains the claude-automation-recommender skill, whose `mcp-servers.md` file guides which MCP servers to suggest. MCP is the Model Context Protocol, and its servers connect Claude to external tools and services.

**Which signals lead to context7?**
Two rows of the quick-reference detection table do. One is the presence of popular npm packages. The other is `@anthropic-ai/sdk`, for which context7 is suggested as a route to Anthropic docs.

**What if the documentation has gaps?**
The file lists that case under Exa MCP, with finding examples as the use. Exa MCP sits in the AI & ML group and is rated best for web search and research. It is also recommended for research tasks that need current information and for competitive analysis such as market research.

**What does a frontend framework trigger?**
A codebase built with React, Vue or Next.js suggests Playwright MCP.

**Can a server carry knowledge from one session to the next?**
Memory MCP is listed as best for persistent memory across sessions. The file recommends it for long-running projects, for storing user preferences and for learning patterns. Its claimed benefit is that project context, decisions and patterns are remembered by Claude across conversations.

**How are hosting and tracking services detected?**
GitHub MCP follows from a GitHub remote, and Linear MCP follows from `.linear` or Linear references. Package scopes identify two more: `@aws-sdk/*` for AWS MCP and `@sentry/*` for Sentry MCP.

**Do Exa MCP and Memory MCP have detection patterns?**
Neither appears in the quick-reference table. Their entries list situations for recommending them instead.